A museum installs guide kiosks powered by Claude Sonnet 5.5, and the backend stores chat state under the kiosk's device ID. When one visitor walks off and another starts asking questions, leftover assistant content from the first chat sometimes gets merged into the new one.

That is a session-handling fault under preserved thinking, which applies to Claude Fable 5.2, Mythos 5.2, Fable 5.1, Mythos 5.1, Opus 5.5+, Sonnet 5.5+ and Haiku 5.5. Each `thinking` block's `signature` records the conversation that produced it: the `system` prompt, the set of `tools` and every earlier message. The Claude API recomputes that record from the request and requires a match, which a block replayed under a different conversation can fail.

The audit question is whether any thinking block can cross conversations, for example through shared session keys or multiplexed users. Keying the state per conversation keeps each block with its own history.